For a one-off adjustment to how much a single Claude workspace may use a model, a browser is enough. Pick the workspace from the dropdown menu labeled **Workspace**, find the model, and press the **Edit** control next to it. These controls are on the Claude Console's Rate limits page, which displays the same information that the Rate Limits API exposes programmatically and lets you set workspace limits without calling that API.